Codename goose served Block both as a productivity tool and as a testing ground, according to Anthropic's case study. While focused on internal productivity, Block was developing customer-facing AI products and prioritizing quality before wider deployment, using its internal goose deployment to develop the infrastructure and design principles for its next generation of customer offerings. Bradley Axen, Block's Principal Data and Machine Learning Engineer, said, "The big opportunity is having an LLM translate someone's intent into actions on our systems."